A skill folder should not contain a README.md, yet people who come across a shared skill still need installation instructions. Anthropic's skills guide handles this by keeping a clear README for human visitors apart from the skill folder, with example usage and screenshots provided as well. All of this lives in a public GitHub repo, the first step that "The Complete Guide to Building Skills for Claude" recommends for distributing a skill.